The maintainer of a screenwriting assistant keeps a spreadsheet tracking how long each Claude API capability might take to reach an AWS-hosted route. He prototypes against Anthropic's API directly, his company pays for software through AWS, and he assumes that anything delivered through AWS trails behind.

That assumption doesn't fit Claude Platform on AWS. Anthropic itself operates this service, and for that reason its API surface matches the first-party Claude API with same-day parity. The prototype's requests carry over with the same bare model IDs, such as `claude-opus-5-6`, while authentication uses SigV4 request signing and billing runs through AWS Marketplace.

Parity is the rule, but some per-feature exceptions exist, so he should confirm availability for each feature that the assistant depends on. The varying release schedules he expected belong to Amazon Bedrock, a different, partner-operated service that AWS runs with a subset of features.